A missing token means different things depending on why Claude stopped. With `end_turn`, the turn is over. With `refusal` or the rare `schema_enforcement_failed`, the response's tool calls must not be run, and in the second case the response is discarded. With `model_context_window_exceeded`, or with `max_tokens`, `server_timeout` or `pause_turn` and a resumption type such as `unavailable`, the response has stopped with no token, and a turn left that way can still be continued. These cases belong to Resumable Messages, a beta feature of the Claude API (header `resumption-2026-10-08`) that returns a resumption token when a paused turn can be resumed.